**How to turn on async tools for a Claude Managed Agents session**

Async tools let an agent in Claude Managed Agents keep working while its tool calls run. These steps enable the feature.

1. **Confirm the platform.** The feature is in beta on the Claude API, Claude Platform on AWS, and Claude Models on Google Cloud (Anthropic managed).

2. **Confirm the model.** The supported model IDs are `claude-fable-5-2`, `claude-mythos-5-2`, `claude-fable-5-1`, `claude-mythos-5-1`, `claude-fable-5`, `claude-mythos-5`, `claude-opus-5-6`, `claude-opus-5-5`, `claude-opus-5`, `claude-opus-4-8`, `claude-sonnet-5-6`, `claude-sonnet-5-5`, `claude-sonnet-5`, and `claude-haiku-5-5`. On Claude Platform on AWS, the three Claude Mythos models are not listed, and the other eleven are.

3. **Send the beta header.** Requests need `managed-agents-2026-04-01`.

4. **Set the field when you create the session.** Async tools are switched on for one session at creation, by giving `async_tools` this value:

```json
{
  "async_tools": {"type": "enabled"}
}
```

The snippet shows only that field, not the rest of the session creation request.

5. **Check your client.** A tool call *waits on you* while it needs a confirmation or a result from your application, or from your worker in a self-hosted sandbox. Your client has to answer each such call when the call's event arrives. A client that you wrote for sessions without async tools might need an update to do this.